An answer from Claude that was cut short leaves an application two options: label it as incomplete, or keep generating from the point where it stopped. To label it, add a line such as "[Response truncated due to max_tokens limit]" or "[Response truncated due to context window limit]" after the text. The Claude Messages API indicates which applies through `stop_reason`, whose value is `max_tokens` or `model_context_window_exceeded`. If Resumable Messages (beta) are enabled, use that feature's procedure instead. A Python version follows.

```python
notes = {
    "max_tokens": "[Response truncated due to max_tokens limit]",
    "model_context_window_exceeded": "[Response truncated due to context window limit]",
}
text = next((block.text for block in response.content if block.type == "text"), "")
if response.stop_reason in notes:
    text = f"{text}\n\n{notes[response.stop_reason]}"
```